Members of a gym chain ask an agent to book them into spin classes, and the booking code lives on the gym's own server. How does that server learn that the agent wants a booking, and for which class? On Claude Managed Agents, such a function is a custom tool, and each invocation shows up in the session's event stream as an `agent.custom_tool_use` event. `event.name` identifies the tool and `event.input` holds its arguments.

```python
import json

with client.beta.sessions.events.stream(session_id=session.id) as stream:
    for event in stream:
        if event.type == "agent.custom_tool_use":
            print(event.name, json.dumps(event.input), event.evaluated_permission)
```

Seeing the event is not enough reason to book. Its `evaluated_permission` decides whether the client runs the tool. When the value is `"allow"`, the Python server performs the booking and replies with a `user.custom_tool_result` event whose `custom_tool_use_id` is `event.id`.